**Get Workspace on Google Cloud, Anthropic managed: URL and auth?**

The host is `claude.googleapis.com`, and you authenticate with a gcloud application-default access token sent as a Bearer token. The Claude API route for Get Workspace (beta organization workspaces group) is appended after a prefix made of your project, `locations/global` and `claudeOrganization/invoke`:

```bash
curl https://claude.googleapis.com/v1/projects/$ANTHROPIC_GOOGLE_CLOUD_PROJECT/locations/global/claudeOrganization/invoke/v1/organizations/workspaces/$WORKSPACE_ID \
    -H 'anthropic-version: 2026-10-21' \
    -H "Authorization: Bearer $(gcloud auth application-default print-access-token)"
```

Set `ANTHROPIC_GOOGLE_CLOUD_PROJECT` to the Google Cloud project and `WORKSPACE_ID` to the ID of the Workspace you want. The `$(...)` part runs `gcloud auth application-default print-access-token` and places the printed token in the `Authorization` header, where a direct call to `api.anthropic.com` would carry an API key.